`lock_settings` is the resource name for a Zoom account's locked settings in granular-scopes.md, the granular OAuth scopes reference of the partner-built Zoom plugin in Anthropic's knowledge-work-plugins repository. The two endpoints are not symmetric. "Update locked settings" lists `account:update:lock_settings:master` and `account:update:lock_settings:admin`, but "Get locked settings" lists only `account:read:lock_settings:master`, with no `:admin` scope beside it.